A plant should not have to supply its profile and rates again for every task, so Claude for Manufacturing has a single skill record them one time. That skill is `onboarding`, and subsequent runs locate what it wrote without needing a folder, a project or an upload. The arrangement is laid down in `shared/replies.md`, which applies across all skills of the plugin. Claude for Manufacturing lives in anthropics/claude-plugins-official as a reference implementation, and its README states that it is not actively maintained or monitored.